**Q: My manager is nervous about giving an AI access to our Brevo account. I told her Claude won't send a campaign to our list or wipe anything out. Was I right to say that?**

Your description matches what the Brevo listing in the Claude marketplace says. Its wording is: "Claude will never send or schedule email campaigns, and will never delete anything on your behalf." What Claude can do through the Brevo connection is generate HTML email templates and draft email and SMS campaigns, which are saved to your Brevo account for you to review before sending. One detail to mention to her is that the plugin's tool list includes `templates_send_test_template`, a template tool with "send" in its name. The listing's statement about never sending or scheduling refers to email campaigns.